**Comparison: compare-keywords and niche-report**

Keyword Research for Etsy, a plugin in the Claude marketplace, ships with the Makebox connector (connecting to mcp.makebox.ai) and five skills: compare-keywords, find-keywords, keep-keyword-list, learn-from-top-listings and niche-report. Two of these, compare-keywords and niche-report, both deal with competition on Etsy, but they work at different scales.

| | compare-keywords | niche-report |
|---|---|---|
| Subject | A list of Etsy keywords or tags | A product niche on Etsy |
| What it looks at | Estimated searches and competing listings | Demand, competition, leading listings and shops |
| What it gives back | Which phrases to keep, swap or drop | A study of the niche, including listing ideas |
| Typical request | A seller pastes tags or keywords, or asks which is better | A seller asks whether a niche is worth it |

The compare-keywords skill begins with wording that the seller already has. Given a pasted set of tags, it weighs the phrases by estimated searches and competing listings and then sorts them into those worth keeping, those to swap and those to drop.

The niche-report skill addresses a broader question about a whole category of product. Its description names two bases for the study: a saved MakeBox report or a quick free look. From either one, it examines demand and competition in the niche, identifies leading listings and shops, and offers ideas for listings.

A seller weighing whether to enter a product area would turn to niche-report, while one deciding between specific tags would turn to compare-keywords.